A backend developer's group-creation job fails, and her logs show only the number 403. She wants the logs to say more so that the on-call engineer can tell one failure from another.

The job calls the Create RBAC Group endpoint of the Claude API, `POST /v1/organizations/rbac_groups`, available to Claude Enterprise organizations only. This endpoint can return the error code `sandbox_egress_restricted` with HTTP status 403. The code is found in the response body, as the value of `error.details.error_code`. Her handler should parse the body and log that value beside the status.

The handler also needs a fallback branch. Like any method, this endpoint can return the general HTTP errors of the Claude API, so a failure will not always carry `sandbox_egress_restricted`.